The server-side layer is the data access layer in which a Zoom App reaches the Zoom REST API through its own backend, the server that handles OAuth, REST API calls and business logic. The architecture guide in the Zoom plugin's zoom-apps-sdk skill lists the data available here as the full Zoom API, including users, meetings and recordings. OAuth tokens are required to use it.